**Claude's reply stops partway through a tool call and `stop_reason` says `max_tokens`. What should my code do?**

Send the request again with a larger `max_tokens`. In the Claude Messages API, `max_tokens` is the request parameter that limits the length of the response, and a `stop_reason` of `max_tokens` tells you that Claude reached that limit before finishing. When the cutoff happens during tool use, the remedy is a retry with a higher value. If the failing request set `max_tokens=1024`, for example, repeat it with a number above 1024.

A response in which Claude has finished asking for a tool looks different: its `stop_reason` is `tool_use`, and it holds one or more `tool_use` content blocks with an `id`, a `name` and an `input`.